Residents using a city council's meeting-minutes explorer can expand any claim to read the original wording. To fill that panel, the site makes a second database query and stitches paragraphs together.

The wording already comes back in the response when the minutes are passed as `search_result` blocks, with citations enabled, to the Claude Messages API. Each `search_result_location` citation has a `cited_text` string: the full text of the cited block or blocks, concatenated. It equals `content[start_block_index:end_block_index]` of the search result, joined together.

Suppose a result's `content` array holds three text blocks: the motion at position 0, the debate at 1 and the vote at 2. A citation with `start_block_index` 1 and `end_block_index` 3 has a `cited_text` made of the complete debate block followed by the complete vote block. The panel can display that string directly. It is never a substring of a block, since citations cover whole blocks.